**My monitoring only counts results that have an `error_code`, and it shows zero failures, yet users say Claude's scripts crash sometimes. How can both be true?**

You're counting one of two failure paths in the Claude API's code execution tool. An `error_code` appears for tool errors, inside the tool result block:

```json
{
  "type": "bash_code_execution_tool_result",
  "tool_use_id": "srvtoolu_01VfmxgZ46TiHbmXgy928hQR",
  "content": {
    "type": "bash_code_execution_tool_result_error",
    "error_code": "unavailable"
  }
}
```

A script that starts and then crashes takes the other path. Its `content` has the type `bash_code_execution_result`, with a non-zero `return_code` and the error messages in `stderr`. Branch on the `type` inside `content`: count error types by their `error_code`, and count ordinary Bash results as failures whenever `return_code` isn't 0.